**Which boxes to tick when adding the bot to a Discord server**

Yuki mentors a student robotics club. She created a Discord bot to relay messages to Claude Code, but it isn't in the club's server yet, and the long list of permission checkboxes has her guessing.

The bot is for Claude Code's Discord channel, an MCP server plugin that pushes messages into a running session (research preview). To invite it, Yuki goes to **OAuth2 > URL Generator** in the Discord Developer Portal, selects the `bot` scope and enables these seven permissions:

- View Channels
- Send Messages
- Send Messages in Threads
- Create Public Threads
- Read Message History
- Attach Files
- Add Reactions

Opening the generated URL adds the bot to her server. Her next step is at the Claude Code prompt: `/plugin install discord@claude-plugins-official`.